**Three stages in the life of a linked Console organization's activity record**

A Claude Enterprise tenant has one parent organization, which centralizes identity, SSO and SCIM, and linked organizations beneath it. This timeline follows one linked Claude Console organization that adopts Enterprise Frontier Safeguards (EFS) while the parent's Compliance API is off.

**Stage one: the terms are accepted.** Agreeing to the EFS and Enterprise Data Controls terms switches on the Compliance API for this organization, and recording of its activity begins. Nothing changes for the parent or for the sibling organizations. On the Console's Compliance page (`platform.claude.com/data-controls/compliance`), the **Compliance API** toggle is locked on, and the organization cannot switch it off itself.

**Stage two: the organization reads its own record.** It needs a Console Admin API key created after acceptance. Keys from before that moment can be rejected with "Insufficient scope: Activity Feed" or "Key not restricted to the organization". The fresh key is confined to this organization and sees none of the others under the parent. Used against the Admin API's Get Compliance Settings endpoint, it returns `state.type` equal to `enabled`, which confirms the setup.

The record has a gap during this stage. When a member signs in or a group changes, the activity belongs to the parent organization, and since the parent's Compliance API is off, it goes unrecorded.

**Stage three: the parent turns the Compliance API on.** Every linked organization now has its activity recorded. Visibility widens as well: a key for the parent organization can read the EFS organization's activities, and that access covers the activities recorded in stages one and two, before the parent enabled anything.